`requestedAccessTokenVersion: 2` is a setting on the Microsoft Entra app registration that represents the Claude API audience. It makes tokens for that audience v2.0, the version that the standard Azure Workload Identity Federation setup assumes. An existing registration that you reuse may emit v1.0 tokens instead, and these differ in claim names and values. Decode a sample token and check `ver` before writing the Anthropic federation rule.

```bash
az ad app update --id "$APP_ID" \
  --identifier-uris "api://$APP_ID" \
  --set api.requestedAccessTokenVersion=2
```